A finance operations manager has a written travel and expense policy and no wish to convert every paragraph into if-then settings in a software tool. Brex addresses this with AI-powered policy interpretation, one of the capabilities that Claude powers in its platform. According to Anthropic's case study on Brex, finance teams can upload policy documents directly into the system instead of building complex rule configurations. The AI interprets the documents, which eliminates the need to translate policies into technical rules or decision trees. For the manager, the step is to upload the policy document itself to Brex. The translation work that she was bracing for is the part that the study says this capability removes.